Nobody on a ski-resort booking team wants to alter live behavior in peak season, but they suspect that Claude Fable 5.1 sometimes receives reasoning written before the conversation was edited. Their idea of replaying traffic in a staging copy looks slow.

Production can be observed directly. Claude Fable 5.1 has preserved thinking, and a request that fails the prefix check, because `system`, `tools`, or an earlier message changed after a thinking block was produced, might get no error. The failing blocks then reach the model and are billed.

To surface them, add the beta header `thinking-binding-controls-2026-08-01` to Claude API requests, leave `prefix_mismatch_behavior` unset, and log `input_transformations` from every response. The header adds that array without changing what the model receives. Each block that failed and still reached Claude appears as a `thinking_mismatch_allowed` entry.